A payroll lead discovers during testing that a monthly review failed to catch an error until long after the pay run. He asks what such a failure is called and what to weigh when judging it.

The `sox-testing` skill in the finance plugin of Anthropic's knowledge-work-plugins repository defines a Deficiency as a case where a control does not allow management or employees to prevent or detect misstatements on a timely basis. When Claude classifies one under step 6 of the skill's workflow, it is told to consider three things:

- the likelihood of misstatement
- the magnitude of potential misstatement
- whether compensating controls exist

Deficiency is one of three categories in the skill, alongside Significant Deficiency and Material Weakness. The skill does not provide audit or legal advice, so the payroll lead's SOX assessment should go to qualified financial professionals before use in audit documentation.